**Key attach on an EFS linked workspace**

Attaching a customer's encryption key to a linked workspace under Enterprise Frontier Safeguards (EFS) on Claude Platform is permanent. A linked workspace is one dedicated to a single customer through their user profile. After the attach, you cannot delete Anthropic's record of the key. Archiving the workspace doesn't change that, and neither does deleting the user profile as well. Weigh this before creating the workspace with the key selected.